The Shippo connector for Claude uses OAuth for sign-in. Its Claude marketplace listing states: "Sign in once with Shippo over OAuth." The connector brings Shippo's multi-carrier shipping software to Claude, and its actions, such as comparing real-time rates, buying or refunding labels, and tracking packages, all run against the user's own Shippo account.